**Does my Claude Code sandbox cover everything Code Mode does?**

*I have sandboxing set up in Claude Code. If I switch on Code Mode, the whole script Claude writes is boxed in, right?*

No, only part of it. Code Mode is an experimental, off-by-default feature where Claude writes JavaScript that makes tool calls. Your sandbox settings reach the shell commands that this JavaScript launches, and nothing more. The JavaScript runs outside the sandbox, and so do the file, web, and MCP tool calls it makes. If you want the script and those calls isolated as well, run Claude Code itself inside a container or a virtual machine.